**The install line that `claude plugin validate` suggests for my plugin's README says `<owner>/<repo>`. Why didn't Claude Code fill it in, and what should I do?**

That line comes from the `Advice` block (Claude Code v2.1.295 or later), and the fix depends on what you validated.

- **The plugin's own directory:** if the marketplace lists the plugin from a directory inside its own, validate the marketplace's directory instead. If it lists the plugin from elsewhere, such as a GitHub repository, fill in `<owner>/<repo>` yourself.
- **The marketplace's directory:** Claude Code takes the source from the `origin` remote of the `.git` directory at the top of that directory. When it can't use that remote, such as when none exists, replace the placeholder with your marketplace's source by hand.